**My custom output style in Claude Code only changes how Claude talks. Do the normal coding instructions stay in place automatically?**

They don't by default. Claude Code has a section of built-in software engineering instructions, and a custom output style leaves that section out unless you opt in. The frontmatter field that controls this is `keep-coding-instructions`, and it defaults to `false`. Set it to `true` in the style's Markdown file to keep those instructions alongside your own:

```markdown
---
name: Diagrams first
description: Lead every explanation with a diagram
keep-coding-instructions: true
---
```

That suits a style like yours, which adjusts communication while Claude goes on coding the same way. Omit the field when Claude won't be doing software engineering. One condition applies: Claude Code has a full system prompt and a shorter one, and only the full prompt contains this section.